HIPAA eligibility does not extend to Claude Managed Agents, which is in beta. The status is "Not eligible", and it applies to all Managed Agents sub-features. Permission policies, the settings that control which agent, MCP and custom tool calls can run, are one such sub-feature, so they are not eligible for HIPAA either.